# Glossary: credentials and attribution in the Compliance API Activity Feed

**Actor.** The object on each activity that says who or what performed it. Its `type` value tells you which other fields are present.

**`api_actor`.** A request to the Claude API or the Compliance API made with a customer-issued API key. Key fields are `api_key_id`, `ip_address`, and `user_agent`. For Compliance API calls, the key type makes no difference: Compliance Access Keys and Admin API keys both appear this way.

**`admin_api_key_actor`.** An organization admin using an Admin API key for management of users, invites, workspaces, or API keys. The key is identified by `admin_api_key_id`, alongside `ip_address` and `user_agent`.

**`anthropic_actor`.** Anthropic acting on the organization, through internal tooling for instance. The `email_address` field is there so that the shape is consistent with `user_actor`. Its value is `null` every time, since individual emails do not represent Anthropic operators.

**`system_actor`.** Automated background work by Anthropic systems that uses neither a user credential nor a customer credential. The `service` field gives the process name when it is known and is otherwise `null`.

**On-behalf-of process.** Work that Anthropic runs for a particular user. It can be recorded as `user_actor` for that user and not as `system_actor`, so filtering on `system_actor` can miss it, and a `user_actor` entry does not prove that the person acted.

**`0.0.0.0`.** A value of `ip_address` on four memory activities: `platform_memory_store_created`, `platform_memory_created`, `platform_memory_updated`, and `platform_memory_deleted`. It indicates that no client address was recorded. It is not a marker for an on-behalf-of process, because it does not reveal whether the user or Anthropic acted.